`drive.py` is the Playwright script included in the `verify` skill of Anthropic's claude-quickstarts computer-use-demo. Its usage line lists five required arguments and one optional one:

```
drive.py <port> <model|-> <tool_version|-> <prompt> <outdir> [wait_secs]
```

Passing `-` for the model or the tool version keeps the default, and `wait_secs` is 180 when omitted. Playwright must be installed first, in any venv:

```sh
pip install playwright && python -m playwright install chromium
```